**Q: My MCP server shows as failed in Claude Code's `/mcp`. The script path in `.mcp.json` is relative, but the script sits right beside that file, so the path can't be the problem, can it?**

A: It can, and it frequently is. The failed status in `/mcp` means the server failed to start, and relative file paths in `command` or `args` are a frequent cause. Those paths resolve against the directory you launched Claude Code from. They don't resolve against the location of `.mcp.json`.

If you started Claude Code from a different directory than the one holding `.mcp.json`, a path that looks right next to that file points somewhere else. Read each relative path in `command` and `args` as starting from your launch directory and check that it still reaches the script.